`authentication_error` with status 401 doesn't always point to a bad Claude API credential. When the message starts with the text below, the credential is valid and a setting blocked a browser request:

```
CORS requests are not allowed for this Organization
```

The organization and workspace settings that cause this include legacy zero data retention (Legacy ZDR) and HIPAA readiness. They block the request even if it has the `anthropic-dangerous-direct-browser-access: true` header, and no Claude Console setting overrides the block.